**We run Haiku for most traffic, and a colleague says tool search is Opus-only. True?**

No, it isn't limited to Opus. The tool search tool, which lets Claude find and load tool definitions on demand, is available on Claude 4.5 and later models. Supported Haiku models include `claude-haiku-4-5-20251001` and `claude-haiku-5-5`. Other supported examples are `claude-sonnet-4-6`, `claude-opus-4-5-20251101`, and `claude-opus-5-6`. The same model requirement covers both variants: regex (`tool_search_tool_regex_20251119`), where Claude searches with patterns, and BM25 (`tool_search_tool_bm25_20251119`), where it searches in natural language. Your choice between those two does not change which model generation you need.